Four stakeholders on a hotel concierge chatbot sent four wishes: "something balanced", "the latest Sonnet", "Sonnet 5.5, like the pilot", and "Sonnet 5". The developer has to work out how many models were actually requested from the Claude API.

The answer is three. The Claude Sonnet 5 line has three distinct IDs: `claude-sonnet-5` for Claude Sonnet 5, `claude-sonnet-5-5` for Claude Sonnet 5.5, and `claude-sonnet-5-6` for Claude Sonnet 5.6.

The first two wishes collapse into one. "Balanced" resolves to `claude-sonnet-5-6`, as does any phrase that picks a Sonnet by attribute, including "latest sonnet", "newest sonnet" and "cheapest sonnet". The person recalling the pilot means `claude-sonnet-5-5`. The last request, taken literally, is `claude-sonnet-5`, which is a different model from Claude Sonnet 5.6.